**Which HubSpot properties are searchable by default**

For HubSpot tickets, the default searchable properties are `subject`, `content`, `hs_pipeline_stage`, `hs_ticket_category` and `hs_ticket_id`. Deals use `dealname`, `pipeline`, `dealstage`, `description` and `dealtype`, and companies use `name`, `domain`, `website` and `phone`. Contacts have the longest set: `firstname`, `lastname`, `email`, `phone`, `hs_additional_emails`, `fax`, `mobilephone`, `company` and `hs_marketable_until_renewal`. As documented by the hubspot-api skill in Anthropic's claude-tag-plugins repository, these are the properties covered by the `query` parameter of `POST /crm/v3/objects/{type}/search`.